A team that calls Claude through an AWS account may ask when a new model arrives, when an old one retires, and how large each context window is. For Claude Platform on AWS, the first-party Claude API supplies all three answers. Launches usually fall on the same day, though this is typical timing and not a guarantee. Deprecations and retirements follow the first-party schedule, and each model's context window has the same size.